**`outcome_evaluations` in an Archive Session response**

`outcome_evaluations` is a list on the Managed Agents session that the Claude API's beta Archive Session endpoint returns. Its entries have type `outcome_evaluation` and carry `outcome_id` (prefixed `outc_`), `description`, `explanation`, `iteration`, `completed_at` and `result`.

```json
{
  "completed_at": "2026-03-15T10:02:31Z",
  "description": "Produce a 2-page summary as summary.md",
  "explanation": "All five sections present with inline citations.",
  "iteration": 0,
  "outcome_id": "outc_011CZkZRSw2kEfs6ncTVmjxP",
  "result": "satisfied",
  "type": "outcome_evaluation"
}
```